Snow reports for a ski resort's mobile app are written by Claude, and the company's Claude Console organization already has zero data retention (ZDR). This winter the developer moves the report writer to Claude in Microsoft Foundry and ticks "ZDR: inherited" on the migration checklist.

That line is wrong. The data retention settings of a Claude Console organization, any kind of ZDR included, don't govern calls made through Foundry. Inheritance fails between Azure subscriptions too: ZDR on a sister resort's subscription doesn't extend to this one.

On Foundry, Anthropic configures retention for each Azure subscription, and legacy zero data retention (Legacy ZDR) is off unless Anthropic has enabled it for that subscription. To have it on the new one, the resort asks its Anthropic account team or its Microsoft seller. Only eligible customers can get it, subject to Anthropic's approval.